A page of Plugin results from the Claude API is sized at 20 items when the caller sets nothing. Any size from 1 to 100 can be requested instead. The setting that controls this on the List Plugins endpoint, `GET /v1/organizations/plugins`, is the `limit` query parameter:

```
GET /v1/organizations/plugins?limit=50
```

Claude Enterprise organizations are the only ones with this endpoint. It is unavailable with HIPAA readiness enabled and for Claude Platform (Claude Console) organizations.